**`claude plugin validate` passed, so I can submit to Anthropic's plugin directory now?**

There's one more step. Checking a plugin before submission has two parts. The first is the Claude Code command, given the path to your plugin folder:

```bash
claude plugin validate ./expense-reports
```

It prints `✔ Validation passed` when the manifest and any component files parse, and names the field to fix when they don't. The second is in the developer portal at https://claude.ai/directory/manage, where you select **Validate**. The portal runs every validation check. It validates the manifest, README, license, and scripts at submission, and the directory requires a license and a README of at least 40 words.